An incomplete review does not protect a file from expiry in an Enterprise Frontier Safeguards (EFS) bucket, which is why the review file lifetime should exceed the case response time by 8 days or more. The clock starts when a case, summary, notice or response is written or replaced, and runs 2555 days (about 7 years) unless set to another number between 1 and 9999. Shortening it reaches files already stored: older ones can expire and earlier versions can disappear. The CloudFormation parameter is `ReviewExpiryDays`.